**I thought the Files API meant handing my file straight to `messages->create()`. Is it really a separate call in PHP?**

Yes, the Claude Files API workflow in the Anthropic PHP SDK has two steps. You upload the file with `$client->files->upload()`, and then the message refers to that upload by its ID, `$file->id`.

```php
use Anthropic\Core\FileParam;

$file = $client->files->upload(
    file: FileParam::fromResource(fopen('changelog.txt', 'r'), contentType: 'text/plain'),
);

$message = $client->messages->create(
    model: 'claude-opus-5-6',
    maxTokens: 1024,
    messages: [['role' => 'user', 'content' => [
        ['type' => 'document', 'source' => ['type' => 'file', 'fileID' => $file->id]],
        ['type' => 'text', 'text' => 'List the breaking changes.'],
    ]]],
);
```

No beta header is involved, provided you run SDK 0.43.0 or later. If you gave the file an expiry, a message sent after that time fails.